Priya maintains an inventory service in which one small change touches a controller, two helper modules, a test file and a build script. She has been pasting files one at a time into a chat window, copying the answers back, and running the tests herself between rounds. The suggestions keep missing code that lives in files she never pasted.

Claude Code suits this work. It is an agentic, AI-powered coding tool: it reads the codebase directly, edits files, runs commands, and integrates with development tools. Because it understands the entire codebase and can work across multiple files and tools, Priya can give it the whole job instead of fragments. Its purpose is building features, fixing bugs, and automating development tasks, and she can use it from her terminal, her IDE, the desktop app, or a browser.